**Listing an Organization's Workspaces with the Claude API**

The Claude API retrieves an organization's Workspaces through List Workspaces, a `GET` request to `/v1/organizations/workspaces`. The endpoint is documented under the beta organization API, and it returns its results one page at a time.

A basic call needs no query parameters:

```bash
curl https://api.anthropic.com/v1/organizations/workspaces \
    -H 'anthropic-version: 2026-10-21' \
    -H "Authorization: Bearer $ANTHROPIC_API_KEY"
```

Four top-level fields come back. The `data` field holds an array of `BetaWorkspace` objects. The `first_id` and `last_id` fields give the IDs at either end of that array, and each can be null. The boolean `has_more` reports whether more results exist in the direction that was requested.

The basic call does not return every Workspace, because two kinds are excluded unless the caller asks for them. Archived Workspaces appear only when `include_archived` is `true`, and the organization's default Workspace appears only when `include_default` is `true`. Both parameters are optional booleans that default to `false`, and each one controls its own category. A request that sets only `include_default=true` adds the default Workspace and still omits the archived ones.

To include both kinds, set both flags:

```bash
curl "https://api.anthropic.com/v1/organizations/workspaces?include_archived=true&include_default=true" \
    -H 'anthropic-version: 2026-10-21' \
    -H "Authorization: Bearer $ANTHROPIC_API_KEY"
```

Even with both flags set, the response is a single page, so `has_more` has to be checked before the list is treated as complete.